A procurement lead forwards a software supplier's contract to the legal department. The product has AI features, and the lawyer reading it wants to know whether the supplier may train on the company's data, who bears liability, and what happens if the underlying model is swapped.

The Vendor AI Reviewer in the `ai-governance-legal` plugin of Anthropic's Claude for Legal repository addresses those questions. It reviews vendor AI terms for four things: training-on-data, liability, model-change, and policy gaps. The command is:

```
/ai-governance-legal:vendor-ai-review
```

Like the other practice-area plugins, this one is built around a cold-start interview that learns the lawyer's playbook and a `CLAUDE.md` practice profile that every skill reads from. The review it returns is a draft; the attorney remains responsible for the positions taken with the supplier.